A developer at a design agency feeds the Compliance API Activity Feed into a log viewer. Since mid-November 2026, sign-outs from freelancers who use personal email addresses have stopped appearing, while those from staff still arrive.

A change on November 13, 2026 accounts for the gap. The Activity Feed no longer records activities that belong to a member's account for every member. It records them only when the member's email address is on a domain that the parent organization has verified. These activities include sign-outs, account deletions, and sign-ins by email link or social login.

Two things did not change. Activities recorded before the change stay in the feed, so the freelancers' older entries remain available. SSO sign-ins are recorded as before. The missing entries reflect the new recording rule, so the log viewer's code does not need a repair.